A portfolio specialist sees a concentration number for a household and asks what it should be measured against. For a second household, he knows of no policy or tolerance on record.

The `/pre-meeting` skill of the Claude for Financial Advisors plugin lets no figure go in bare, anywhere in the prep doc. Claude is told to pair each risk, scenario, drift, allocation or concentration figure with the household's own reference. Three kinds qualify: its IPS band, its assigned model's risk profile, or a stated tolerance that the run already pulled from meeting notes. The figure is framed strictly as within or outside that reference, never as good or bad.

With none of the three on file, as may be true of the second household, the doc says "no stated reference on file". Claude neither invents a reference nor drops the figure.